# Worked example: who gets web search under Claude Enterprise custom roles?

On Claude Enterprise plans, a custom role is a set of permissions that can grant or restrict capabilities, including four tied to conversations: Chat (on web, desktop, and mobile apps), Code execution and file creation, Memory across conversations, and Web search. Whether a member ends up with a capability depends on a four-level precedence chain in which the most restrictive level wins. This example traces Web search for Dana, whose role is set to "Custom."

**Level 1: platform-level overrides.** Anthropic may force-enable or force-disable some features for an organization as part of its contract. Nobody can change these in organization settings. Assume no override touches web search here.

**Level 2: the organization-level setting.** An Owner or Primary Owner has turned web search on for the entire organization. Had it been off, the trace would stop, because no custom role can grant a feature disabled at this level.

**Level 3: custom role permissions.** Dana holds two custom roles. "Writers" does not include Web search, and "Researchers" does. A single granting role is sufficient, so Dana has the capability at this level.

**Level 4: the user-level setting.** The feature is available unless Dana has disabled it in her own settings. She has not, so she can use web search in conversations.

Two variations show the chain at work. If Dana turns web search off herself, she loses it despite the "Researchers" role. If an Owner later disables web search for the organization, Dana loses it regardless of what either role says.